# Approvals in a session that doesn't stand still

In Claude Managed Agents (beta, header `managed-agents-2026-04-01`), a tool call whose `evaluated_permission` is `ask` waits for the client to send a `user.tool_confirmation` event. An approval screen built for sessions without async tools may picture the agent as frozen until every pending call is decided. Async tools, which let the agent keep working while calls are open, remove that picture: a call that waits on you doesn't stop the agent's other work.

The status `requires_action` therefore promises less than before. With three calls pending, the thread can return to `running` after the reviewer decides one of them, or before the reviewer touches any. The reverse also holds for chat input. A screen that disabled its message box at `requires_action` can leave it enabled and send messages while calls remain open.

For `bash` calls, the consequence is practical. The shell's state can change between the moment the call's event appears and the moment the reviewer confirms it, so the command may run against a shell that differs from the one the reviewer had in mind.

An approval tool often handles sessions that some other code created. It can tell how to behave from `async_tools` on the session response (Java and PHP: `asyncTools`; C# and Go: `AsyncTools`), which holds `{"type": "enabled"}` when a session is created with the feature on. The parsing should accept a `type` or a field that it doesn't know.

Teams that serve calls through `EnvironmentWorker` or the session tool runner have one more step: moving to the latest version before using async tools. The number of calls that these helpers run simultaneously is the subject of their `max_concurrent_calls` option, spelled `maxConcurrentCalls` in TypeScript and `MaxConcurrentCalls` in Go.